A used-car search agent on Claude Mythos 5.1 checks listings, prices, and service records through a dozen tool calls. The developer fakes activity with canned lines such as "Looking around," which rarely match what is going on. She wants real status text on screen without showing the full reasoning.

The `"updates"` value for `thinking.display` fits. It arrived in beta on September 1, 2026 as the setting's third value and needs the `thinking-display-updates-2026-08-18` beta header. With it, the short progress updates that Claude Fable 5.1, Claude Mythos 5.1, and Claude Fable 5 write between tool calls came back as text, with at most one `thinking` block before a tool call.

The reasoning itself comes back with an empty `thinking` field, as under `"omitted"`. Her interface should display update text when it is present and skip the empty fields.